A finance lead at a small crypto fund has forty treasury addresses in a spreadsheet and two exchange accounts, and she wants all of them tracked in Tres Finance without entering each one by hand. She works in Claude Code with the TRES Finance plugin, which lives in the anthropics/claude-plugins-community repository on GitHub.

The plugin's tres-wallets-upload skill covers this job. It uploads and onboards multiple on-chain wallets or exchange accounts into Tres Finance, taking them from a CSV or Excel file or from entries typed manually. Its description says to use it whenever a user wants to add, onboard or import wallets, upload wallet addresses, ingest wallets, or connect exchanges into Tres, and to always trigger it for any request to "add wallets to Tres". She can phrase her request in any of those ways and then supply her spreadsheet.